Connector usage in the Claude Enterprise Analytics API reports several numbers for each connector, and four of them can move on December 14, 2026 with no change in use if the organization runs Cowork cloud sessions (sessions in Anthropic-managed environments, not on the user's machine). `distinct_user_count` and `unclassified_call_count` can rise, since earlier dates leave out most cloud-session connector use. `read_call_count` and `write_call_count` can fall, since some calls move to `unclassified_call_count`. The earlier dates are not restated, so totals on opposite sides of December 14 should not be compared.